A policy applying to everyone who signed in, or admin access going to someone unintended, were both possible on older Claude apps gateway builds when matcher fields were left blank. The first happened when a policy had a blank `email_domain` and no `groups` list. The second could follow from a blank item in `admin_groups`. Those builds booted without rejecting such configuration. The behavior belongs to gateway versions before v2.1.232; later versions refuse to start and report which field is at fault.